A grant writer, Nkechi, gives the same talk to two audiences. The budget detail slide matters to her board but would bog down the public open house. Her usual workaround is deleting that slide and rebuilding it later.

Claude Slides, the feature for building and presenting decks in Claude, offers **Skip slide** for this. A skipped slide is left out when you present or download the deck, but it isn't deleted. Nkechi can skip the budget slide for the open house and still have it in the deck.

The slide thumbnails handle the rest of her rearranging: she uses them to add, reorder or duplicate slides. She might move the volunteer stories earlier, or duplicate a program slide as the base for a new one. Each change saves as she makes it.